Netomi is a medium-sized software company in North America that builds the AI large enterprises use to help their customers online. It is a customer of the Claude Platform. For years its work took the form of the chat assistant on an airline's or a retailer's website, a channel that reaches only a small share of the people who visit those sites. Puneet Mehta is Netomi's Founder and CEO, and Justin Wexler is its President.